**`content_block_start` to `content_block_stop` for a cited block**

`content_block_start` and `content_block_stop` bracket the deltas of one content block in a Claude API stream. In an example with a citation, the block at `index` 0 produces this order of events:

1. `message_start`
2. `content_block_start`, `index` 0
3. `content_block_delta`, `index` 0, with a `text_delta`
4. `content_block_delta`, `index` 0, with a `citations_delta`
5. `content_block_stop`, `index` 0
6. `message_stop`

Steps 2 to 5 concern the block, and steps 1 and 6 enclose the whole message.